**Checking `/.well-known/oauth-protected-resource` before adding a connector**

`/.well-known/oauth-protected-resource` is a document on an MCP server, and it contains `authorization_servers`. On a Claude Enterprise MCP tunnel, inspect it when the OAuth authorization server is inside your network or its source-IP allowlist blocks Anthropic, and both a tunnel route and split metadata exist for it. The hostname of the authorization server's route has to appear in `authorization_servers`; without it, sign-in can fail. Finding it there means the standard connector steps apply. If it is missing, edit the document before going on.